`get_metrics` is a tool in Anthropic's "Ship Your First Managed Agent" workshop, kept in the anthropics/cwc-workshops repository. The workshop's `incident-triage-runbook` skill records one behaviour of it directly after its triage steps: "Ask `get_metrics` for a name that doesn't exist and it lists the ones that do." An agent that requests a nonexistent metric name gets the list of existing metric names. Metrics the runbook itself refers to include `p99_latency_ms`, `error_rate` and `db_pool_utilization`.